**Q: Our codebase lives on a big server with special hardware. Do I have to give up the Claude Desktop app and work in a terminal to use Claude Code there?**

No. Use an SSH session in the **Code** tab of Claude Desktop, which is where Claude Code lives in the app. In an SSH session, Claude Code runs on the remote machine, and the desktop app on your computer serves as your interface to it. This setup fits codebases that live on cloud VMs, in dev containers, or on servers with specific hardware or dependencies, so your case is a typical one. You pick where Claude runs with the environment selector before sending your first message, and SSH is one of the options alongside your own machine and the cloud.